A refactor routes stored messages through the app's own message types, and the round trip loses detail. On Claude Mythos 5.2, a Claude API model with preserved thinking, the replayed history no longer matches what earlier thinking blocks were signed against. Catching this before release takes a recorded conversation with several turns for every class of traffic, replayed during the build under a setting that fails requests on a mismatch, so the new edit turns the build red. That setting is `prefix_mismatch_behavior: "error"`, and the job is the CI replay.